Interviews with more than a dozen fast-growing startups about agentic coding tools produced five operating principles for shipping with Claude Code. The interviewed companies were described as shipping like organizations ten times their size. Those principles and that description appeared on August 20, 2026, in an article that Michael Segner wrote for claude.com under the title "The Claude Code guide for startups."